**Two token Secrets in one cluster: which one goes?**

A cluster can hold two connect token Secrets after a Helm switch of a Claude Enterprise MCP tunnel: the one created for the new token and the one the pods read before. When the Owner has revoked the previous token, delete the earlier Secret, and repeat this in every cluster that got a new one. Use the name you noted during the switch, which was the former value of `tunnel.connectTokenSecret`.